A hackathon mentor has pushed a container image and tries to register the agent that will run it, but AWS refuses access while checking the image's address. In the Long-Horizon Coding Agent demo (archived repository anthropics/riv2025-long-horizon-coding-agent-demo), `create-agent-runtime` failed in this way:

```
ValidationException: Access denied while validating ECR URI
```

LEARNINGS.md gives the cause: the AgentCore execution role had no read permissions for ECR, where the demo's Docker image is pushed, and the CDK stack does not add them automatically. The workaround is to add an inline policy to the role manually, allowing three actions on resource `*`:

```json
{
  "Version": "2012-10-17",
  "Statement": [{
    "Effect": "Allow",
    "Action": [
      "ecr:GetAuthorizationToken",
      "ecr:BatchGetImage",
      "ecr:GetDownloadUrlForLayer"
    ],
    "Resource": "*"
  }]
}
```